**A single address for IAM details and audit log types**

https://platform.claude.com/docs/en/api/claude-models-on-google-cloud-anthropic-managed-iam-permissions is the address of the IAM permissions reference for Claude Models on Google Cloud (Anthropic managed), the offering in which Anthropic operates the Claude API for use through a Google Cloud project. Although its title mentions only IAM permissions, the page also holds the offering's roles and its audit log types. A developer can therefore check an audit log type and a role such as `roles/claude.admin` in the same place.